`server_tool_use` without a matching result block signals an incomplete server tool call when it appears in a Claude API response together with a client `tool_use` block. Server tools are run internally by Claude, while client tools are run by your code. The server tool's result block arrives in a later response. Your reply is a user message that contains only the `tool_result` blocks for the client tools, sent with the same `tools` array as before.